**Worked example: validating a SQL revenue analysis**

Suppose an analyst has a SQL query comparing revenue across two periods and submits the query and its results with `/validate-data`, a skill in Anthropic's Data Analyst plugin. The first three steps of the skill's workflow would apply as follows.

Step one reviews methodology on five points. Question framing asks whether this is the right question and whether it could be interpreted differently. Data selection asks whether the tables and time range are appropriate. Population definition looks for unintended exclusions. Metric definitions asks whether "revenue" is defined clearly, used consistently and matches what stakeholders understand by it. Baseline and comparison asks whether the time periods, cohort sizes and contexts are comparable.

Step two runs the pre-delivery QA (quality assurance) checklist, whose data quality part has six checks. Source verification confirms that the right tables were used. Freshness confirms that the data is current enough and that the "as of" date is noted. Completeness looks for unexpected gaps in the time series or missing segments. Null handling checks null rates in key columns and whether nulls were appropriately excluded, imputed or flagged. Deduplication confirms that neither bad joins nor duplicate source records caused double-counting. Filter verification confirms that every WHERE clause and filter is correct and excludes nothing unintentionally.

Step three tests the analysis systematically against seven cataloged pitfalls: join explosion, survivorship bias, incomplete period comparison, denominator shifting, average of averages, timezone mismatches and selection bias. Join explosion would matter if the revenue query contained a many-to-many join, because such a join silently multiplies rows and inflates counts and sums.